**Using `isPlaced` for a text fallback**

`isPlaced`, on the result of `$.ui.place`, tells a Claude Code mod whether its transcript row was drawn. Since the call (Claude Code v2.1.314 or later) doesn't always show a row, a `command.run` hook can branch on that field. This JavaScript hook for a `/build-status` command returns an empty object when the row appears and a text reply when nothing draws it.

```javascript
on('command.run', { command: 'build-status' }, async ($) => {
  const placed = await $.ui.place({ id: 'build-status' })
  return placed.isPlaced ? {} : { text: 'Build: passing' }
})
```